# Comparing "What Caused This Event" Fields in TypeScript Agent SDK Hooks

Hook callbacks in the TypeScript Agent SDK run at named events, and several inputs include a string literal that classifies the event. The field name changes from one input to another.

| Hook event | Field | Possible values |
|---|---|---|
| `UserPromptExpansion` | `expansion_type` | `"slash_command"`, `"mcp_prompt"` |
| `PreCompact` | `trigger` | `"manual"`, `"auto"` |
| `PostCompact` | `trigger` | `"manual"`, `"auto"` |
| `PreModelSwitch` | `source` | `"command"`, `"picker"`, `"sdk"` |

For prompt expansion, the classifier travels with the command itself. `UserPromptExpansionHookInput` includes `command_name`, `command_args` and `prompt` every time, and `command_source` optionally.

The two compaction inputs share their classifier and differ in one field each. `PreCompactHookInput` offers `custom_instructions`, and `PostCompactHookInput` offers `compact_summary`, which is always a string.

`PreModelSwitch` runs while a requested model change has not yet taken effect. Its input names the models in `from_model` and `to_model` and adds `requested_model`. It then estimates the cost of sending the conversation again to the new model. That estimate consists of `context_tokens`, the boolean `prompt_cache_warm`, a `cache_ttl` of `"5m"` or `"1h"`, `estimated_cache_write_usd`, and a `pricing` value of `"configured"`, `"catalog"` or `"default"`.

These inputs express a missing value in two ways. `custom_instructions` and `requested_model` are declared as `string | null`, so the property is required and may hold `null`. `command_source` is declared with `?`, so the property can be left out entirely. A strict comparison with `undefined` misses the first pair, and a strict comparison with `null` misses `command_source`. The `??` operator handles all three.